**I'm writing a wrapper that adds `thinking.block_binding` to Claude calls on different platforms. What does the per-platform logic need to cover?**

Placement and a fallback, but not the name. The thinking block-binding controls (`thinking.block_binding` and `input_transformations`) use beta `thinking-binding-controls-2026-08-01`, spelled the same on the Claude API, Claude Platform on AWS, Amazon Bedrock and Vertex AI.

For Claude in Amazon Bedrock and for Vertex AI, send it as a header:

```
anthropic-beta: thinking-binding-controls-2026-08-01
```

For Bedrock InvokeModel, it goes in the `anthropic_beta` body field instead:

```json
"anthropic_beta": ["thinking-binding-controls-2026-08-01"]
```

Wherever the header is rejected, fall back to strip-and-retry. Treat Microsoft Foundry separately, because support for these controls is unconfirmed there.